Two actions in the Amazon Bedrock process for offering customers zero data retention (ZDR) go on hold for one kind of account: opting the AWS account in, and setting its retention mode to `none`. The opt-in waits for a reply from the Anthropic account team, whom you inform before you begin. The mode change is replaced by contacting that team, since `none` can block the model involved. The accounts concerned are those that serve Claude Fable, and the warning about the mode applies equally to a project that serves Claude Fable.